Programmatic tool calling on the Claude API, in which Claude's code calls tools from a code execution container, can be debugged with a few routine practices. Logging all tool calls and their results makes the flow traceable. Monitoring container IDs shows whether containers are being reused properly. Testing tools independently is a step to take before programmatic calling is enabled for them.